**The 8 MiB limit on survey transcript uploads in Claude Code**

A session transcript shared from a Claude Code survey prompt has to fit an 8 MiB upload limit. Long sessions may exceed it, and Claude Code handles that by dropping parts of the share step by step. Sharing can still fail in three ways: every reduced version is unsendable, a network or server error interrupts the upload, or, in setups where Claude Code saves a local archive rather than uploading, writing that archive fails. All three produce the same line: `Couldn't share the transcript.`